Kwame coordinates video shoots for a footwear company. Finished clips come from an outside production studio, and he keeps collecting files from the editors and then loading them into the ad account by hand. He would prefer that the studio deliver straight to where the ads are built.

Lena, by Extuitive, a plugin in the Claude marketplace for Meta (Facebook and Instagram) advertising, offers two routes for getting files in. Its listing says users can upload assets themselves, or send one-time upload links to clients and production partners. Either way, the listing states that files land in the shared library and the ad account, ready to publish. Kwame can send the studio a one-time link, and the editors' clips arrive in his library and ad account without passing through him first.